Unsure which value Claude Code needed for Microsoft Foundry, a systems administrator at a retail chain put both the resource name and the full address into the managed settings on developers' computers, next to the Foundry key. Now Foundry requests fail.

The two ways of pointing at Foundry can't be combined. In Claude Code managed settings that hold a Foundry key, meaning `ANTHROPIC_FOUNDRY_API_KEY` or `ANTHROPIC_FOUNDRY_AUTH_TOKEN`, setting both `ANTHROPIC_FOUNDRY_RESOURCE` and `ANTHROPIC_FOUNDRY_BASE_URL` makes Foundry requests fail. She has to remove one of them, and she makes the change in the managed settings.

Her organization manages Claude Code through the Enterprise Admin Console with Microsoft Foundry as its provider. She keeps `ANTHROPIC_FOUNDRY_RESOURCE`, set to the resource shown on the console's **Connection** page, and deletes `ANTHROPIC_FOUNDRY_BASE_URL`.